**The `egress-check` pod**

`egress-check` is the Kubernetes pod in which you run the egress check script under the runner egress rule for Claude Code's self-hosted Agent Proxy (public beta). Start it from the runner's pod template with `command: ["sleep", "3600"]`, dropping the template's arguments, probes, secret and init container. If you opened direct API access, give it the `direct-api` label as well. After it is running, set the script's `NODE` value for the pod's node, then run this from a shell with cluster access:

```bash
kubectl -n claude-runners exec -i egress-check -- bash -s < egress-check.sh
```